**Stopping crash, error, and performance reports**

Diagnostic metadata about crashes, errors, and performance flows from Claude Desktop on third-party (3P) to Anthropic by default; the text of prompts and responses is never part of it. An administrator who wants to stop these reports sets `disableEssentialTelemetry` to `true` in managed configuration. Product analytics are a different category with a separate key. On devices that get their configuration from a bootstrap server, the reports are off unless the server's response sets `disableEssentialTelemetry` to `false`.